The team-chat skill in the Zoom plugin advises where the text of a Zoom Chatbot API slash command should be parsed: on the developer's server. Among the pitfalls in its slash-commands example, it says, "Don’t rely on client-side parsing; parse on your server." In the pattern the skill describes, the command text reaches the app's webhook in a `bot_notification` event (or equivalent). The Zoom plugin is a partner-built Claude plugin published in Anthropic's knowledge-work-plugins GitHub repository.